"In the retry function, around line 88, the timeout looks wrong." A backend developer reviewing Claude's work in the Code tab of Claude Desktop has been typing messages like this, copying snippets and line numbers into the chat so that Claude knows which spot he means.

He can mark the spot in the file instead. Claude Desktop v2.19675.0, released 2026-10-01, added comments on lines of an open file in the Code tab's Files pane. He opens the file there and has two ways to leave a note: click the + beside a line, or select text and choose Add comment. The comment is sent with his next message, so after writing it he sends a message to get it to Claude.